The Message Batches API, which processes Claude API requests asynchronously in groups, supports most of the features of the Messages API. Vision, tools and prompt caching are among those that work inside a batch. The support is broad but not complete: a few options, such as `stream`, can't be set on a batched request.